Nothing on the screen matches what the colleague on the phone describes. A podcast hosting company is handling a leak on its early private link to Claude, and the admin sees neither the notice nor the credential name being read out to him.

This happens with a research preview MCP tunnel in claude.ai when the organization doesn't have access to MCP tunnels. The tunnel's page then shows a **Tunnel token** in place of a banner or **Beta token**. What he can do with that token decides the response:

- If he can show its value, he follows the "This is a beta tunnel" steps: an Owner revokes the Tunnels API keys, removes the connectors, and archives the tunnel, which is permanent.
- If he can only rotate it, he follows the **Beta token** steps. When that token could be exposed, an Owner rotates it, which disconnects the tunnel clients using it.